# Reading Claude Code Managed Settings for RBAC Groups

The beta Claude API for organizations includes a resource named RBAC Groups, which handles the Claude Code managed settings that belong to individual groups. Its endpoints sit under the path `/v1/organizations/claude_code/managed_settings/rbac_groups`, and it supports four operations: list, get, set and delete. Two of the four only read data, and both use the GET method.

The first read operation is List RBAC Group Claude Code Managed Settings. It is sent to the base path with no group identifier:

```
GET /v1/organizations/claude_code/managed_settings/rbac_groups
```

This call lists the RBAC Groups that have Claude Code managed settings. The order of the results carries meaning, because the groups appear highest precedence first.

The second read operation is Get RBAC Group Claude Code Managed Settings. It adds `{rbac_group_id}`, the placeholder for a group's identifier, to the end of the path:

```
GET /v1/organizations/claude_code/managed_settings/rbac_groups/{rbac_group_id}
```

Where the list call reports which groups have settings, this call retrieves the Claude Code managed settings of the one RBAC Group named in the path.

The resource also defines two named types. `BetaClaudeCodeRBACGroupManagedSettingsSummary` is an object type. `BetaClaudeCodeRBACGroupStatus` is a union type, meaning that a value takes one of several alternative forms. It has three: `BetaClaudeCodeRBACGroupStatusActive`, `BetaClaudeCodeRBACGroupStatusDeleted` and `BetaClaudeCodeRBACGroupStatusUnknown`.